# Worked example: handing a document to every session

Suppose a team runs a daily order report through the `anthropic_beta_deployment` resource of the Anthropic Terraform provider (public beta), and wants each session to start with a short style guide. Events in the resource's `initial_events` list go to each session immediately after it is created, so the guide belongs there.

A `system_message` cannot hold a document. Its `content` list is for system content blocks to append, these are text-only, and each one needs a `text` object wrapping a `text` string. The team therefore uses a `user_message` with a `document` block.

That block has three optional attributes. `title` names the document, `context` gives the model additional context about it, and `source` says where the document data comes from.

```terraform
initial_events = [
  {
    user_message = {
      content = [
        {
          document = {
            title   = "Report style guide"
            context = "Formatting rules for the daily report."
            source = {
              text = { data = "Start with a total, then list each order." }
            }
          }
        },
        {
          text = { text = "Compile yesterday's orders into report.md." }
        },
      ]
    }
  },
]
```

The guide is short plain text, so the `text` form of `source` fits, with the content in `data`. Three other forms exist. A PDF can be embedded with `base64`, which pairs base64-encoded `data` with a MIME type in `media_type`, such as "application/pdf". A previously uploaded file is referenced with `file` and its `file_id`. A document that should be fetched is given with `url`, whose `url` string is its address.

```terraform
source = { base64 = { data = "...", media_type = "application/pdf" } }
source = { file = { file_id = "..." } }
source = { url = { url = "..." } }
```